A freelance IT consultant named Hana is setting up Claude for a client that sells running socks and ships through ShipBob. While writing the setup notes, she wants to record how the link between the two services is authorized and whose data it reaches.

The ShipBob connector for Claude uses OAuth, a standard way of authorizing one service to access an account on another. ShipBob's listing in the Claude marketplace states the point in one sentence: "Uses OAuth, so your data stays secure and scoped to your account." The claim about security and scope is ShipBob's own.

Hana's notes can therefore say that authorization runs through OAuth and that, according to ShipBob, the data is scoped to the client's account. Within that account, the connector gives Claude live access to orders, inventory, products and shipments across every channel and fulfillment center.